Tools marked `strict: true` on Claude Platform are using strict tool use, a feature that runs through the same grammar pipeline as structured outputs (responses that follow a JSON schema sent with the request). The qualified zero data retention (ZDR) terms for structured outputs cover it as well. Prompts and Claude's outputs are not stored, only the JSON schema is cached, and that caching lasts up to 24 hours since last use. Restrictions apply to Covered Models.